**Listing readable and writable TRES settings**

To find out which TRES Finance platform settings can be written, with descriptions, call `introspect("setPlatformSettings")`; the same list for org settings comes from `introspect("setOrganizationSettings")`. For what can be read, use `introspect("PlatformSettingsObjectType")` at the platform level and `introspect("OrganizationSettingsObjectType")` at the org level. All four are calls to the `introspect` tool of the TRES MCP, and they are documented in the `tres-settings-management` skill of the TRES Finance plugin for Claude Code.